cURL offers a route to the Claude API that needs no Anthropic SDK. It fits two situations: the developer works in a language that lacks an official SDK, or the task calls for raw HTTP requests. The call sends a JSON body straight to the Messages endpoint.

```bash
curl https://api.anthropic.com/v1/messages \
  -H "Content-Type: application/json" \
  -H "x-api-key: $ANTHROPIC_API_KEY" \
  -H "anthropic-version: 2026-10-21" \
  -d '{"model":"claude-opus-5-6","max_tokens":16000,"messages":[{"role":"user","content":"Name three rivers in Europe."}]}'
```